**Will sessions from before we enabled risk detection get reviewed?**

*Quick sanity check before I switch this on. I believe risk detection in self-hosted Claude Managed Agents only picks up sessions created from that point forward, so day one should cost almost nothing. Am I right?*

That assumption is wrong: the first check looks backward. It reviews sessions from the last 28 days, so a session from two weeks ago falls inside the window, while one from six weeks ago falls outside it.

Plan for that history when you estimate day one. Each review calls Claude Haiku 5.5, and your server's inference provider bills you for the call. Later checks run daily and cover sessions that are new or changed since the previous check.